An input token count larger than any one prompt is expected in a Claude API response where the executor model called the beta advisor tool. The executor, which performs the task, runs in several iterations, and later iterations receive the grown conversation again with earlier iterations' output inside it. The response adds these up field by field. That is why the top-level `usage` values, among them `input_tokens`, `output_tokens` and `cache_read_input_tokens`, are totals across executor iterations.